**I saw `BetaRunnableTool` in both Java and PHP samples for Claude. Same name, so same construction, right? And Ruby too?**

The name is shared, but construction differs. A `BetaRunnableTool` pairs a tool with the function that the beta tool runner executes when Claude calls it. Java imports it from `com.anthropic.helpers` and builds it with a factory method, given an annotated input class:

```java
@JsonClassDescription("Add two numbers together")
static class CalculateSum {
    @JsonPropertyDescription("First number")
    public double a;

    @JsonPropertyDescription("Second number")
    public double b;
}

BetaRunnableTool calculateSum = BetaRunnableTool.of(
    CalculateSum.class,
    input -> BetaToolResultBlockParam.Content.ofString(
        String.valueOf(input.a + input.b)));
```

PHP imports it from `Anthropic\Lib\Tools` and calls the constructor, `new BetaRunnableTool(definition: [...], run: ...)`, where `definition` is the tool's JSON schema definition and `run` is a closure. For Ruby, you write a subclass of `Anthropic::BaseTool` instead.